Whose permissions apply when Claude works through an identity and fraud plugin? One Claude marketplace listing answers the question in these words: "Every action runs as the authenticated user and respects your existing Didit roles and permissions." The statement is the listing's claim about its Model Context Protocol (MCP) server, the Didit MCP server.